An agency that wants usage telemetry from Claude for Government products in its own OpenTelemetry collector needs a collector that accepts OTLP over HTTP, since gRPC is not used. Members' devices send the data themselves, which means their networks must be able to reach the collector. The administrator supplies only a base address such as `https://otel-collector.example.gov:4318`, because every product adds the paths it needs. That address goes in **Telemetry endpoint** on the admin portal's **Config** page, which covers all products. Until it is filled in, telemetry stays off.